**Postmortem (illustrative): a nightly comparison job that changed agent versions unnoticed**

**Setup.** A team runs one Claude Managed Agents session each night through the TypeScript SDK and compares results across nights. An agent is a versioned configuration object, and each session names the agent it runs in its required `agent` field.

**What happened.** The job passed `agent: agent.id`. That plain string, such as `"agent_abc123"`, resolves to the latest version, so once a newer version of the agent existed, the job ran it. The sessions also had no label and no spending limit, which slowed the investigation.

**Options considered.** The field takes three forms: the ID string (latest version), the pinned object `{type: "agent", id, version}`, and `{type: "agent_with_overrides", id, version?, ...}`, which changes configuration for one session only. A repeatable comparison needs the pinned form.

**Fix.**

```ts
const session = await client.beta.sessions.create({
  agent: { type: "agent", id: agent.id, version: agent.version },
  environment_id: environmentId,
  title: "Nightly comparison",
  metadata: { job: "nightly" },
  budget: { type: "limit", max_list_cost: { amount: "500", currency } },
});
```

1. The pinned object holds the run to one version. The team stores the version number that it means to test instead of looking up the newest one.
2. `title` is an optional human-readable name that appears in logs and dashboards, and `metadata` holds the team's own key-value pairs (at most 8 keys).
3. `budget` is a hard cap on the session's spend. The `amount` is counted in cents, so `"500"` means $5, and `currency` is a variable holding the currency value.

**Limitation.** The cap covers only sessions created after the fix. A budget can be changed or removed later, but a session created without one can never gain one.